**I have Claude Code sessions open on my laptop and on my desktop. I'd like a heads-up before Claude on one machine sends a message to a session on the other. Is there a toggle somewhere?**

The setting you want is `isolatePeerMachines`, which asks you before Claude messages your sessions on other computers. Claude Code 2.1.361 (January 6, 2027) added an option for it in `/config`, so you can type `/config` in a session and set it there.

That release also added a way to stop the `isolatePeerMachines` prompt for the current session. It suits a session in which you expect many messages to your other computer and don't want to approve each one. Stopping the prompt this way applies to the current session.